To remember which plan a landlord picked, a lease-explainer app adds the plan name to its return address. It registered `https://app.example.com/oauth` and now sends `https://app.example.com/oauth/pro`. The flow never comes back, and the callback logs show no error either.

In Claude Platform OAuth (beta, subject to change), `auth.claude.com` requires `redirect_uri` to match a registered URI exactly. A registered URI doesn't work as a prefix, and wildcards aren't supported. The silent logs have the same cause: errors go to the redirect URI only when it matches a registered one, and for any other value the browser isn't redirected.

The app should send the registered string unchanged, or register the longer URI as well. Exact matching has one exception, for local development: a URI registered with an asterisk as its port, such as `http://localhost:*/callback`, matches any port.